A web developer for a fitness studio asks how to embed a meeting in the class page and also mentions the REST API. She worries that an automated router will hand her API documentation instead of embedding help.

The example `zoom-general` router in the partner-built Zoom plugin, in Anthropic's knowledge-work-plugins repository, prevents that. Its `pickPrimarySkill` function checks SDK intents first, as a hard guardrail so that SDK embed and custom-video requests do not fall back to REST. In the code, `s` holds the keyword signals detected in the query:

```ts
if (s.meetingCustomUi) return 'zoom-meeting-sdk-web-component-view';
if (s.meetingEmbed && !s.customVideo) return 'zoom-meeting-sdk-web';
if (s.meetingEmbed) return 'zoom-meeting-sdk';
if (s.customVideo && !s.meetingEmbed) return 'zoom-video-sdk-web';
```

Custom meeting UI wins first. A prompt with "embed meeting" and "rest api", and no custom video, goes to `zoom-meeting-sdk-web`. Meeting embed plus custom video goes to `zoom-meeting-sdk`, and custom video without embed goes to `zoom-video-sdk-web`.